A workspace rate limit caps how much of a Claude Console organization's API capacity the automatically created "Claude Code" workspace can take. It is set on the Console's Rate limits page. The limit matters because, for most organizations, Claude Code traffic in that workspace counts toward the organization's overall API rate limits.